Every time a homeowner adds a message in a renovation planning chat, the backend recalculates which part of the conversation to mark for caching and moves the marker by hand. That bookkeeping code is the part of the service that the developer most wants to delete.

Automatic caching, launched for the Claude Messages API on February 19, 2026, took over this job. A developer added a single `cache_control` field to the request body, and the system cached the last cacheable block on its own. As the conversation grew, the cache point moved forward with it, so no manual breakpoint management was required.

For the renovation chat, the change is to remove the marker-moving logic and send that one `cache_control` field in each request body. At launch, the feature was available on the Claude API and Microsoft Foundry.